**My loop breaks out at the first failed browser action and returns results only for what actually ran. The next request gets rejected. Why?**

Some calls were left without an answer. With the browser use toolset (`browser_toolset_20260801`), the Claude API requires a matching `tool_result` for every member `tool_use` from an earlier turn, a member being one of the toolset's tools such as `type` or `key`. Calls you skipped after a failure count, and a single unanswered one produces `invalid_request_error`. Have the loop continue through the remaining calls without executing them, emitting a result for each ID:

```json
{
  "type": "tool_result",
  "tool_use_id": "toolu_01FkP8rTz6uYh2mNq4LsXw7v",
  "toolset_name": "browser",
  "is_error": true,
  "content": "Not executed: an earlier action in this turn failed."
}
```